Every Friday, Tomás, a warehouse operations lead, has a page of scribbled priorities that he spends an hour reformatting into something his supervisors can work from.

He can hand that step to Claude by creating a doc artifact, which is a document Claude builds from a chat and which can be shared for a team to edit. He gives Claude his notes and describes the result he wants, for example:

"Here are my notes for next week. Add them to a doc my team can edit. Include what's due, who owns what, and flag anything that carried over from last week."

Claude then creates the doc right next to the conversation. When it is ready, Tomás can add teammates from his organization. His Claude plan determines what he can make and share.